**Q: I'd rather not start blocking prompts for everyone on day one. Does Claude Enterprise give me a gentler way to phase in inference hooks?**

Three rollout controls are offered. Shadow mode always allows content through. Role-based exclusions let an organization make exceptions by role. Percentage-based rollouts let it deploy by percentage. Beyond those, organizations can customize failure-policy tolerance, timeouts and other settings to match their risk tolerance. Inference hooks is Anthropic's inline data loss prevention feature, in which the organization's server returns an allow or deny verdict on prompts and tool call responses before they reach Claude. Anthropic listed these options on August 5, 2026, when the feature became available in beta.